Resending every failure was the first policy at an audiobook marketplace that has Claude write blurbs in bulk. Some titles went through on the second try, while others were rejected again with an unchanged payload.

The Message Batches API, which processes Messages requests asynchronously, gives enough detail to separate the two groups. A failed request has the result type `errored`, and the Python SDK exposes the cause at `outcome.error.error.type`. The value `invalid_request_error` marks a validation error, so the request body has to be fixed before it is sent again. Treat any other type as a server error, which can be retried directly.

```python
import anthropic

client = anthropic.Anthropic()
needs_fix, retry_now = [], []

for result in client.messages.batches.results("msgbatch_01HkcTjaV5uDC8jWR4ZsDV8d"):
    outcome = result.result
    if outcome.type == "errored":
        if outcome.error.error.type == "invalid_request_error":
            needs_fix.append(result.custom_id)
        else:
            retry_now.append(result.custom_id)
```

`custom_id` identifies which original request each list entry refers to.